To learn which post did best and which single thing to fix first, a Claude user can rely on a review of the last 30 days across every network connected in Metricool. That review opens with a glance at the whole brand. It comes from `metricool-insights`, the account performance skill in the Metricool Social Media Management plugin.